# Code review: an hourly cost export from Claude for Government

The change under review calls the Analytics API (beta), which returns a Claude for Government organization's estimated cost. It is meant to export hourly cost for two products in date order.

```bash
curl "https://<claude-for-government-host>/gateway-api/v1/organizations/analytics/cost?starting_at=2026-10-01&time_bucket_width=1h&group_by[]=product&products[]=desktop,m365&order_by=total_tokens&limit=5000" \
  -H "x-api-key: <your-admin-api-key>" \
  -H "anthropic-beta: analytics-usage-cost-2026-08-24"
```

**Range.** `starting_at` must be an RFC 3339 timestamp with a UTC offset, no earlier than July 1, 2026, and no more than 365 days back. `ending_at` is missing, and `time_bucket_width` requires it. It is exclusive and may be at most 31 days after the start, so `2026-11-01T00:00:00Z` captures all of October.

**Lists.** Several values go in by repeating a `[]` parameter: `products[]=desktop&products[]=m365`. Add `--globoff` too, or curl interprets the brackets.

**Sorting.** `total_tokens` is a sort key for usage, as are `output_tokens`, `uncached_input_tokens`, and `requests`. Cost sorts by `amount`, and both paths accept `time`, which has an effect only with `time_bucket_width`. Because `order` defaults to `desc`, date order needs `order_by=time` with `order=asc`.

**Paging.** `limit` runs from 1 to 1000 and already defaults to 1000, so drop it. A month of hourly rows for two products can exceed one page. Check `has_more` in the response and pass `next_page` as the `page` parameter to read the following page.

The corrected first request:

```bash
curl --globoff "https://<claude-for-government-host>/gateway-api/v1/organizations/analytics/cost?starting_at=2026-10-01T00:00:00Z&ending_at=2026-11-01T00:00:00Z&time_bucket_width=1h&group_by[]=product&products[]=desktop&products[]=m365&order_by=time&order=asc" \
  -H "x-api-key: <your-admin-api-key>" \
  -H "anthropic-beta: analytics-usage-cost-2026-08-24"
```

**Units.** The export's column is labeled dollars, but `cost.amount` is in US cents. Divide by 100, so that `"288.678000"` shows as about $2.89.